"Keep both" appears in Claude's Personal Finance when Claude says a bank is already linked, and it is meant for a second login at the same bank, such as a joint or business account. If an account exists under both logins, Claude counts it once when the bank shows it the same way under each. When the bank shows it differently, the account may be counted twice in the totals. Personal Finance is in beta for Pro, Max, and Ultra plans in the US only.